The operations lead at a translation agency asks a developer two questions about Claude Platform access events. Is this particular event really in the record? And is the record we saw last week still intact today?

Each question maps to one of the two proofs in the Access Transparency transparency log, a beta Compliance API feature. Both are checked against checkpoints, the signed statements that commit to the log's entries. An inclusion proof answers the first question by showing that a given event is present at its position under a checkpoint. A consistency proof answers the second by showing that a later checkpoint extends an earlier saved one purely by appending, with nothing removed or changed between them. The developer verifies inclusion for each event of interest, and verifies consistency from last week's saved checkpoint to the current one.